Before running a literature-review prompt, Sofia, a graduate researcher, wants to see its length in tokens. Her lab reaches Claude through Google Cloud (Anthropic managed), and she keeps hunting for a key string to paste into her command.

A request to Claude's beta count_tokens endpoint on that platform authenticates with a bearer token that the `gcloud` command prints. The header is:

```bash
-H "Authorization: Bearer $(gcloud auth application-default print-access-token)"
```

The shell runs `gcloud auth application-default print-access-token` and drops its output after the word `Bearer`, so the double quotes matter. Sofia attaches this header to a POST to `https://claude.googleapis.com/v1/projects/$ANTHROPIC_GOOGLE_CLOUD_PROJECT/locations/global/workspaces/$ANTHROPIC_GOOGLE_CLOUD_WORKSPACE_ID/invoke/v1/messages/count_tokens`, adds `Content-Type: application/json` and `anthropic-version: 2026-10-21`, and sets the model to `claude-opus-5-5`. The reply's `input_tokens` field gives her total, and no Message is created.